**Q: I let a coding assistant manage our Claude Managed Agents files. Can it push changes with `ant apply` without asking me?**

Only by passing `--yes`, which it should not add on its own. A coding agent's shell has no terminal, and there Anthropic's `ant apply` prints the plan and exits with nothing changed unless `--yes` is present. That flag stands for your approval as the owner of the resources. The assistant should show you the dry-run plan and add the flag after you say go ahead:

```sh
ant apply --dry-run -v agents/summarizer.md   # you review this
ant apply --yes agents/summarizer.md          # only after your approval
```

It should also stop and ask if the plan would create or change anything it did not write, and never add `--force` or `--prune` by itself.